An analyst at a manufacturing company builds a report of the hosts that Claude may reach from Slack. Events keep arriving with IDs filled in, but `hosts`, `methods` and `updated_fields` are always blank.

His organization uses a customer-managed encryption key, and that accounts for the blanks. In Claude Tag's Activity Feed, credential events and rule events (which cover domain entries and the hosts and paths tied to a Bundle credential) omit the change details for such an organization. The same happens when the organization couldn't be checked for a key. Fields like these are empty regardless of what changed.

An empty `methods` otherwise means the entry matches every method, so the report must not interpret it that way here. The IDs survive, and he can use `rule_id` or `credential_id` to read the domain entry or credential. The Claude Tag API is in beta, for Claude Enterprise organizations only.